**`BetaScreenshotResult` serves two members**

`BetaScreenshotResult` is the value that both `screenshot` and `zoom` return in a custom browser driver. These are members, or browser actions, of the browser toolset that is in beta in Anthropic's Python and TypeScript SDKs. Claude reads the result as one image block. As with every successful result from the toolset, a `browser_state` block built from the driver's state report comes at the end.